An astronomy-club assistant stores its star catalog for an hour and the night's observing log, which follows it, for five minutes. Its developer writes tests for a cost estimator and needs the edge cases right for `claude-opus-5-6`.

For prompt caching with mixed lifetimes, the Claude API uses three token positions: `A` (last cache hit), `B` (last 1-hour `cache_control` block after `A`) and `C` (last `cache_control` block). Whenever `B` or `C` is larger than `A`, it is necessarily a cache miss. Two extremes deserve tests. When every breakpoint misses, `A` is zero and no tokens are billed as cache reads; the catalog is a 1-hour write and the log a 5-minute write. When the 1-hour breakpoint misses but the final 5-minute breakpoint after it hits, `A`, `B` and `C` land on the same spot, and the whole cached prefix is billed as a cache read.